`main.py` is the file that starts the Python MCP chatbot from the Claude Academy course "Claude with Google Cloud's Vertex AI". After setup is complete, meaning the API key is in `.env` and dependencies are installed, open a terminal in the project directory and run it with UV, which is recommended, or with standard Python:

```bash
# If using UV (recommended)
uv run main.py

# If using standard Python
python main.py
```